# How to send a first message to Claude from Node.js with the Anthropic SDK for TypeScript

**Step 1: Confirm your Node.js version.** The Anthropic SDK for TypeScript supports Node.js 20 LTS or later, and only those versions that have not reached end of life (non-EOL).

**Step 2: Install the package.** The SDK is published on npm under the name `@anthropic-ai/sdk`:

```sh
npm install @anthropic-ai/sdk
```

**Step 3: Make your API key available.** Set the environment variable `ANTHROPIC_API_KEY`. The client's `apiKey` option falls back to `process.env['ANTHROPIC_API_KEY']` by default, so once the variable is set you may leave the option out.

**Step 4: Create the client and send a request.** The client class, `Anthropic`, is the default export of the package, so the import has no curly braces.

```js
import Anthropic from '@anthropic-ai/sdk';

const client = new Anthropic({
  apiKey: process.env['ANTHROPIC_API_KEY'], // This is the default and can be omitted
});

const message = await client.messages.create({
  max_tokens: 1024,
  messages: [{ role: 'user', content: 'Hello, Claude' }],
  model: 'claude-opus-5-6',
});

console.log(message.content);
```

**Step 5: Read the reply.** The call to `client.messages.create` is awaited, and it takes one object with three fields in this example: `max_tokens` set to 1024, a `messages` array with a single user turn, and `model` set to `claude-opus-5-6`. The awaited result is stored in `message`, and the reply is in `message.content`, which the last line prints.